Three sites that no test covered were fixed by a rule sweep after a translation bug surfaced as wrong error positions, according to the Claude Code Migration Kit's RULEBOOK.md template. The bug came from mapping two different things, returns for allocation failure and returns for structural errors, onto the same construct in the target language. The migration where this happened is the one the kit calls Run 2.